**Manual loop or automatic loop in Go?**

A Go developer adding tools to a Claude API application can write the tool use loop by hand or let the SDK run it. The automatic route is the recommended one, unless a person must approve calls before they run or the program needs custom logging or conditional execution. In the Anthropic Go SDK, the component that automates the loop is in beta, comes via the `toolrunner` package, and is named `BetaToolRunner`.

```go
message, err := runner.RunToCompletion(context.Background()) // runner: the tool runner
```